A DevOps contractor ships Claude Code plugins to a client's machines in a read-only folder. One plugin includes an MCP server packaged as a `.mcpb` bundle, and on earlier versions it would not load, because Claude Code unpacked the bundle into `.mcpb-cache` inside the plugin's own folder.

Claude Code 2.1.325 changed where plugin MCP bundles, both `.mcpb` and `.dxt` files, are unpacked. They now go under the plugins directory instead of `.mcpb-cache` in the plugin's folder, so a plugin in a read-only folder loads. He should expect one side effect after the update: any bundle that is fetched by URL downloads again, once.